Five sticky notes sit in no particular order on a whiteboard at a commercial bakery, where a developer is adding safeguards to a Claude recipe-scaling tool. Someone has moved "switch it on" to the front.

That note belongs third. Enterprise Frontier Safeguards (EFS), a beta feature of Claude Platform, is set up in the Claude Console in this sequence:

1. Get access.
2. Add cloud resources, meaning storage buckets and encryption keys.
3. Turn on EFS for a workspace.
4. Set a policy for new workspaces, if wanted.
5. Check the setup.

Access and cloud resources are handled ahead of the workspace step. The bakery may skip part four, which is optional, and it finishes by checking the setup.